# Code review: a Python formatter for Claude Compliance API activities

The function under review turns one activity from `GET /v1/compliance/activities`, parsed into a Python dict, into a line of text.

```python
def describe(activity):
    kind = activity["type"]
    org = activity["organization_id"]
    if kind == "claude_plugin_updated":
        return f"{org}: plugin {activity['plugin_name'].strip()} updated"
    if kind == "prepaid_auto_recharge_updated":
        return f"{org}: recharge at {activity['target_amount']}"
    if kind == "primary_owner_transferred":
        return f"{org}: owner is now {activity['previous_owner_id']}"
```

**Common fields.** On these activities `type`, `id` and `created_at` are optional, and `organization_id` and `organization_uuid` are optional and nullable, so direct indexing can fail. `actor` is not optional, but it can be an `APIActor`, `UserActor`, `UnauthenticatedUserActor` or one of 9 more actor types, so later code should not assume a user.

**Plugin branch.** `claude_plugin_updated` records a plugin update, and both `plugin_name` and `plugin_id` can be missing or null. Calling `.strip()` on null raises an error.

**Recharge branch.** "Recharge at" describes `threshold_amount`, the amount that triggers a recharge. `target_amount` is the target recharge amount. Each is an optional, nullable number in minor units, and the output should state that unit.

**Owner branch.** The field is reversed. `new_owner_id` is the member who became primary owner, and `previous_owner_id` is the member who held the role before the transfer.

```python
def describe(activity):
    kind = activity.get("type")
    org = activity.get("organization_id") or "unknown organization"
    if kind == "claude_plugin_updated":
        plugin = activity.get("plugin_name") or activity.get("plugin_id") or "unknown"
        return f"{org}: plugin {plugin} updated"
    if kind == "prepaid_auto_recharge_updated":
        return (f"{org}: threshold {activity.get('threshold_amount')}, "
                f"target {activity.get('target_amount')} (minor units)")
    if kind == "primary_owner_transferred":
        return (f"{org}: primary owner moved from "
                f"{activity['previous_owner_id']} to {activity['new_owner_id']}")
```